**Setting `max_tokens` to 20 as a test**

Lowering `max_tokens` to 20 in the first Claude API request is a simple way to test how an app handles cut-off JSON from structured outputs. The parameter limits how much Claude can think and write, so at 20 the reply should get cut off, the response's `stop_reason` should be `max_tokens`, and the app's retry with a higher limit should run. Once the test is done, change `max_tokens` back to its earlier value.